**Is a self-hosted Claude Managed Agents server tied to Anthropic's own API for inference, or is there a knob for that?**

There is a knob, and it's called `inference.provider`. It lives in the server's settings file and picks the destination for every model call. If you never set it, the value is `anthropic`: the server calls the Claude API and authenticates with `ANTHROPIC_API_KEY`.

Four other values are available. Three of them point at a cloud provider:

* `bedrock` sends calls to Amazon Bedrock.
* `vertex` sends them to Claude Models on Google Cloud (Google managed).
* `foundry` sends them to Microsoft Foundry.

The last one, `gateway`, routes calls to a model gateway that you run yourself. Some tools and agent settings depend on the provider, so check feature support before you switch.